**Q: A chunk of cases in my Claude app's eval died on timeouts and rate limits. Do those count as failures against my prompt?**

They shouldn't. When categorizing failures in an eval hill-climb (iterating on the app against a fixed eval), these go in the "harness / infra" bucket: the case errored before the model produced any output that could be scored. Auth failures, timeouts, rate limits and environment setup problems all qualify. A content change can't move such cases, so the fix is to repair the harness, the code that runs the eval. Until the repair is done, exclude the errored cases from the score's denominator.